Before approving a move to self-hosting, the CTO of a meal-kit company asks how much of the recipe-planning app's client code must be thrown away. The app creates agents, reads their events and parses errors through the SDK against hosted Claude Managed Agents.

The SDK can stay. A self-hosted Claude Managed Agents server uses the same routes, the same event stream and the same error format as the hosted service, so the SDK works with both.

The two are not identical, though. Some hosted features are unavailable on a self-hosted server, some need a server setting first, and some behave differently, so the app should be checked against those differences before the move. Features such as web tools and fast mode also depend on the server's inference provider. To request access to self-hosted Claude Managed Agents, the company contacts its Anthropic account team.